A `#NAME?` result does not always mean a formula is broken. It can appear on a correct formula that relies, directly or through other cells, on one LibreOffice was unable to evaluate, and the right response is to keep it and inform the user. Error-testing cells such as `IFERROR(B1,0)` behave differently and end up with LibreOffice's fallback, while retained values may be out of date, which also needs disclosing. Anthropic's xlsx skill in the anthropics/skills repository gives this guidance for cells tied to the `not_computed` list from `recalc.py`.